"What if it changes something I didn't mean to change?" A vendor management coordinator asks this before letting an AI assistant near her supplier records. She wants to update one vendor's record in Bitsight and set up an alert, and she wants to see each change before it happens.

The Bitsight MCP server, which connects Claude to an organization's Bitsight data, puts an approval step in front of changes. Write operations, meaning ones that change data, such as creating an alert or updating a vendor record, show the exact action and parameters first. They only run after the user explicitly confirms.

In practice she describes the update in plain language, reads the action and parameters that are shown to her, and then confirms. Until she gives that explicit confirmation, the write operation does not run.